**What the platform handles so your application does not have to**

Building a sandbox, running the loop that picks tools, executing those tools, reporting progress, and signaling that the work is over are five separate jobs in any agent system. In Claude Managed Agents, which is in beta, the platform performs all five once an application sends a user event to a session. In order, they are sandbox provisioning, the agent loop, tool execution, event streaming, and going idle. The application sends the event and then reads the events that come back.